Should an insurance chatbot running on Claude get an extra architectural layer as soon as its job grows more complex? Not as the first move. Two less exhaustive changes deserve consideration beforehand. One is getting the most out of the existing prompts, and the other is giving Claude further capabilities within the prompt to see whether they cover what is needed. These are prompt engineering and additional tools, and prompt chains can be among the tools added.